The smallest working form of an Agent Skill has to identify the Skill and tell Claude how to do the job, and both fit in one file. Identification goes first, as a `name` and a `description` written in YAML between two `---` lines. The how-to follows in Markdown and might consist of a short overview plus a quick-start sample such as this Python snippet for a PDF Skill:

```python
from pypdf import PdfReader, PdfWriter

# Read a PDF
reader = PdfReader("document.pdf")
print(f"Pages: {len(reader.pages)}")
```

That combined file of metadata and instructions is `SKILL.md`.